One runbook has to cover both environments at a bike-sharing operator: production on Kubernetes and a test machine running containers. Its author wants a single way to prove that a certificate really came from the issuer stored beside it.

For a Claude Enterprise MCP tunnel that is moving to a certificate authority (CA) that setup added, Helm and Docker Compose share the same OpenSSL 3 check:

```bash
openssl verify -no-CApath -no-CAstore -CAfile <ca.crt>
```

Only the inputs differ. Helm pipes in `tls.crt` from the `mcp-tunnel` Secret and points `-CAfile` at an exported `ca.crt`. Docker Compose runs it with `sudo` against `data/ca.crt` and `data/tls.crt`. In both cases, `OK` shows that the stored CA signed the stored server certificate, and it is the condition for continuing. With any other output, stop and revoke nothing. Research preview tunnels need release 3.0.0 or later for these steps.